**Published plugin in the Claude directory: which metrics do I get?**

Four kinds, all in the developer portal. For a plugin listed in Anthropic's directory (claude.ai/directory, where people find and add plugins and connectors inside Claude), the usage figures cover:

- installs
- versions
- how often each skill and each MCP server in the plugin runs
- error rates

Skills are the `SKILL.md` files that teach Claude your workflows, and an MCP server is what gives Claude access to your product or data. The run counts are per skill and per server, so you can see which parts of the plugin get used. These figures apply to directory listings, not to plugins you distribute yourself.